Flagging harmful content is the purpose of the automated safety systems that assess certain retained Claude usage data. The data in question comes from models Anthropic has designated for additional safeguards because of their capabilities, Claude Fable 5.2 and Claude Mythos 5.2 among them. Anthropic's policies for these Covered Models call this assessment automated review, and it is the default on every platform where a Covered Model is available.